Nikhil automates staff moves for a bank's developer-tools team. His Rust code already handles workspace membership in the Anthropic organization, so he copied it to move an analyst from one access group to another. The copied `retrieve` and `update` calls do not compile.

Membership of RBAC (role-based access control) groups has a smaller interface in the Anthropic Rust SDK. `client.organization().rbac_groups().members()` offers three methods:

- `list(MemberListParams)` calls `GET /v1/organizations/rbac_groups/{rbac_group_id}/members` and returns `Page<RbacGroupMember>`.
- `add(MemberAddParams)` sends `POST` to the same path and returns `RbacGroupMember`.
- `remove(MemberRemoveParams)` calls `DELETE /v1/organizations/rbac_groups/{rbac_group_id}/members/{user_id}` and returns `DeletedRbacGroupMember`.

Unlike `client.organization().workspaces().members()`, it has no `retrieve` or `update`. Nikhil checks membership with `list`, and he moves the analyst with `add` on the new group and `remove` on the old one.

```rust
client.organization().rbac_groups().members().add(add_params).await
client.organization().rbac_groups().members().remove(remove_params).await
```